**Why a half-right answer earns no credit in RAG grading**

Getting one of two required steps right was not enough in the recorded run of the Claude Cookbook's Retrieval Augmented Generation (RAG) guide (July 2, 2024). An answer that named "develop your test cases" but substituted another second step failed. So did an answer about streaming that dropped a key timing detail, and one that explained Anthropic's direct API setup where Bedrock setup was expected. The judge model, Claude 3.5 Sonnet, gave a binary verdict with no partial score, so all three came out of the end-to-end evaluation as `<is_correct>false</is_correct>`.